In Q1 and early Q2 of 2026, IDC interviewed engineering leaders whose organizations were, in most cases, only months into broad production use of Claude Code. The companies came from four sectors: financial services, manufacturing, healthcare, and professional services. Topics included how the teams use Claude Code, which parts of the software development life cycle show the most value, and what the tool means for the future of the teams' work. These conversations were part of the research for the IDC Business Value Solution Brief for Claude Code, which Anthropic sponsored.